# Two ways to route outside traffic to a self-hosted Claude Managed Agents server

On Kubernetes, the `cma-server` Helm chart of self-hosted Claude Managed Agents runs two servers behind a Service named `cma-server`. They speak plain HTTP on port 8400, and every request from your applications carries the server API key. A load balancer or ingress that terminates TLS therefore has to be in place before any client outside the cluster connects. That front end can send traffic through the Service or straight to the pods.

| | Through the `cma-server` Service | Directly to the pods |
| --- | --- | --- |
| Who skips servers that aren't ready | The Service already does it | The load balancer |
| Readiness probe to configure | None | `/cma-server/readyz` on each pod |
| Handling of a `503` from that probe | Not applicable | Skip that pod |

Readiness is where the two routes differ. The remaining requirements hold for both.

On the way in, request paths and headers must arrive at the server unchanged. Bodies up to 32 MiB must be accepted, and an install that uses the Files API needs higher limits for uploads. A `POST` that a server has already accepted must never be sent again.

On the way out, responses pass through unbuffered and are never cached. The default read timeout is 2 minutes. Git requests get a longer one, 10 minutes, on paths that match `^/cma-[a-z]+/git/`.

Whichever route you pick, test the result from a machine outside the cluster, with your own host name in place of `<host>`:

```bash
curl -s https://<host>/cma-server/healthz
```

A working setup answers with `{"status":"ok"}`.